An admin whose customer support tool runs on Claude opens the vendor's link, starts the application for the beta Enterprise Frontier Safeguards program, and meets a question about how the company is applying. Anthropic's Verification Portal has its own terms for the vendor, "platform" or "partner", and the right choice uses one of them. For a company that arrived by its vendor's link, the selection is **From a platform's link**.